**Who spends the budget: Claude's output versus tool output**

Sorting task budget charges by origin shows where the tokens of an agent run go. A task budget (beta, header `task-budgets-2026-03-13`, on supported models such as `claude-opus-5-6`) is an advisory token allowance for one agentic turn, meaning all of Claude's work on a single user message. Each Claude API request in the turn costs two things: content new to Claude, and whatever Claude generates.

Anthropic's illustration audits a repository with one `bash` tool and `task_budget: {type: "tokens", total: 100000}`.

| Request | New tool result | Generated by Claude | Charge |
| --- | --- | --- | --- |
| 1 | none | 5,000 | 5,000 |
| 2 | 2,800 | 4,000 | 6,800 |
| 3 | 1,200 | 6,000 | 7,200 |

*Thinking and tool calls.* The first assistant message combines thinking with a `tool_use` block, and both draw on the allowance. It ends with `stop_reason: "tool_use"` and the countdown close to 95,000. In request 2, more thinking and a call to `grep -rn "eval(" src/` add 4,000.

*Tool results.* Claude did not write the 2,800 tokens of `npm audit` output or the 1,200 tokens of grep output, but it had not seen them before, so they count.

*The answer.* The findings report is plain text and gets no exemption. At 6,000 tokens it is the largest single item, and `remaining` is near 81,000 at `stop_reason: "end_turn"`.

*Repeats.* These add nothing. The client sent the user message three times and the first assistant message twice, and each was counted once.

Generated tokens sum to 15,000 and tool results to 4,000, giving the 19,000 spent out of 100,000.